The head of a security operations team has money for detection and a long list of tools to choose from. Where should the first effort go? Anthropic's Zero Trust guide for AI agents advises instrumenting two measurements before investing anywhere else in detection. The first is dwell time, defined as how long passes between an anomaly occurring and a human becoming aware of it. The second is coverage, the fraction of alerts that actually get investigated. The guide gives two reasons for starting here. These are the two metrics that AI-assisted automation has the greatest leverage to move, and they matter most when exploit windows shorten. The guide notes elsewhere that AI-accelerated offense has already compressed exploitation timelines.